**Questions and answers: external storage and service accounts in the Anthropic TypeScript SDK (beta)**

*Where are the two resources found?*
Both are beta resources of the organization API. External storage is `client.beta.organization.externalStorage`, with the base path `/v1/organizations/external_storage`. Service accounts are `client.beta.organization.serviceAccounts`, with the base path `/v1/organizations/service_accounts`.

*Which methods do they have in common?*
Each has `create`, `list`, `retrieve` and `update`. `create({ ...params })` POSTs to the base path and `list({ ...params })` sends a GET to it. `retrieve` and `update` take an ID and then a parameters object, using GET and POST on the base path plus the ID. For storage, that argument is `externalStorageID` and the path is `/v1/organizations/external_storage/{external_storage_id}`. For accounts, it is `serviceAccountID` and `/v1/organizations/service_accounts/{service_account_id}`.

*What do those calls return?*
`create`, `retrieve` and `update` return a `BetaExternalStorage` on the storage resource and a `BetaServiceAccount` on the accounts resource. The lists come back as `BetaExternalStoragesPageCursor` and `BetaServiceAccountsPageCursor`.

*How is external storage activated?*
Call `client.beta.organization.externalStorage.activate(externalStorageID, { ...params })`. It sends `POST /v1/organizations/external_storage/{external_storage_id}/activate` and returns a `BetaExternalStorage`.

*Which external storage method returns a `BetaDeletedExternalStorage`?*
That is `delete(externalStorageID, { ...params })`, which sends `DELETE /v1/organizations/external_storage/{external_storage_id}`.

*What does `POST /v1/organizations/service_accounts/{service_account_id}/archive` correspond to in the SDK?*
It is the request behind `client.beta.organization.serviceAccounts.archive(serviceAccountID, { ...params })`, which returns a `BetaServiceAccount`.